An agronomist wants to learn how to check published statistics with Claude and has two candidates for a first try: a crop yield trial from his own specialty and an intriguing astrophysics paper.

He should start with the crop trial. Statistical verification in Claude.ai, where Claude extracts a paper's claims and reruns each analysis on the uploaded raw data, is best begun on papers in the user's own field, because expertise helps discern what is plausible. That knowledge works in both directions. When Claude flags an issue, he can judge whether it is a real error or a misunderstanding of field-specific practice. When Claude says everything checks out, he can assess whether it tested the right assumptions. Beginning in familiar territory also lets him quickly grasp the best practices for working with Claude on this kind of check.